The URL `https://api.anthropic.com/v1/organizations/claude_tag/bundles/{bundle_id}/credentials/{credential_id}` addresses one credential in a Claude Tag Bundle. Sent with `POST`, it updates that credential and answers with the updated version. Sent with `DELETE`, it removes the credential and answers with the removed credential's ID in the field `bundle_credential_id`. Both requests are in the Claude Tag API, a beta that only Claude Enterprise organizations can use.